**Perimeters, IP filters and deny policies around an EFS bucket**

A VPC Service Controls perimeter that covers your Google Cloud bucket for Enterprise Frontier Safeguards (EFS, in beta) customer-owned storage must carry an ingress rule for Anthropic. The rule admits Anthropic's accounts to `storage.googleapis.com`, and it admits them from any source. Two further controls deserve a check during the same review: IP filtering and IAM deny policies. Neither one may reach Anthropic's accounts.